**Which should come first with a Claude Managed Agents session: connecting to the event stream or posting the prompt? Sending first feels more natural to me.**

Connect first. A session's event stream delivers only events that occur after it opens. If you send the message and connect afterwards, whatever happens in the gap never reaches you through that stream. The pattern is called stream-first, and in the TypeScript SDK it looks like this:

```typescript
const stream = await client.beta.sessions.events.stream(session.id);

await client.beta.sessions.events.send(session.id, {
  events: [
    { type: "user.message", content: [{ type: "text", text: "Review the auth module" }] },
  ],
});

for await (const event of stream) {
  console.log(event.type);
}
```

Awaiting `events.stream` before calling `events.send` means the stream is already live when the message goes out.